The framework-integrations guide in the Zoom plugin's video-sdk skill sets one rule that applies to every framework it covers: the Zoom Video SDK for web, published as `@zoom/videosdk`, must run client-side. The Zoom plugin is a partner-built plugin in Anthropic's knowledge-work-plugins repository on GitHub. Its guide treats client-side execution as a common pattern, so each framework integration, whether Next.js, Nuxt 3 or a Vue single-page app, needs to handle it.